A design agency is listing the repositories it wants an agent to maintain. One is normally cloned over SSH, one stores its images in Git LFS, one was renamed last month, and one lives in a GitLab subgroup.

Each runs into a limit of the self-hosted Claude Managed Agents server. The server supports neither SSH nor Git LFS. It refuses redirects, so the old URL of a renamed repository won't be followed, and the current URL is the one to supply. A repository URL also has one owner and one repository name, as in `https://git.example.com/studio/website`. A subgroup adds another level, so a repository in a GitLab subgroup can't be used.

Authentication has a fixed form too. The Git host must accept the token as the password of HTTP Basic authentication, with `x-access-token` as the username. Confirm that before adding the host to `git.allowed_hostnames`, the list of permitted Git hosts.